The social studies reference of Anthropic's `k12-lesson-differentiation` skill sets a guided annotation frame as the default primary scaffold for below-level students. The frame is either SOAPS (Source, Occasion, Audience, Purpose, Subject) or HAPP (Historical context, Audience, Purpose, Point of view). If the teacher confirms that sourcing is established practice in the class, Claude is told to shift the scaffold toward contextualization support. For a lesson targeting corroboration, sourcing plus contextualization is the prerequisite baseline.